**Don't I need a webhook server for the agent to call back into my system?**

*A vault doesn't fit our case: we run Claude Managed Agents on self-hosted sandboxes and need an API key. I'd rather not host an endpoint.*

You don't have to. Self-hosted sandboxes don't yet support `environment_variable` credentials, and the fallback for that case, or any secret that vaults can't handle, is a custom tool, which your own application runs.

The agent emits an `agent.custom_tool_use` event. Your orchestrator reads its `evaluated_permission` and, if the call is allowed, makes the request with the credential it already holds. It then returns a `user.custom_tool_result` event over the same authenticated event stream. No public endpoint is exposed, and the sandbox never sees the secret.